The moderation prompt for a birdwatching app's sighting notes has tested well, and launch is next week. The developer's checklist ends at "deploy", with nothing about running the system afterward.

Anthropic lists three best practices for Claude content moderation in production:

1. **Provide clear feedback to users.** When input is blocked or a response is flagged, explain why and how the person can rephrase. Anthropic's examples use the `explanation` field of Claude's JSON response for this.
2. **Analyze moderated content.** Keep track of which types of content get flagged, to identify trends and possible areas for improvement.
3. **Continuously evaluate and improve.** Assess performance regularly with metrics such as precision and recall, then refine the prompts, keywords and assessment criteria.

For the birdwatching app, that adds three checklist items: a helpful rejection message, a record of flagged categories from each Claude API check, and a recurring accuracy review.